A rule that needs to examine what the user typed uses the hookify plugin's prompt event, where the submitted prompt text is exposed as the field `user_prompt`. A rule that needs to examine a shell command uses the bash event, where the command string is exposed as `command`. Completion checks run on the stop event, and for these hookify's field reference directs rule authors to general matching on session state. In each case the event type is set with the `event` key in the rule file's YAML frontmatter.